Claude Fable 5.2 is the escalation step in the capability-first approach on Claude Platform, a strategy that begins by implementing with Claude Opus 5.6. The move has a specific trigger: evals run at `xhigh` or `max` effort still fall short on demanding reasoning or long-horizon agentic work. Effort is the parameter that trades intelligence for speed and cost, and `xhigh` and `max` are levels of it.